"Connect tenant" links a Microsoft Entra tenant to a Claude organization for sensitivity label blocking (beta, Enterprise plans). In a web browser, an Owner or Primary Owner goes to Organization settings > Data and privacy, opens "Blocked sensitivity labels," and clicks "Connect tenant." After signing in with a Microsoft account that holds a required Entra role, such as Global Administrator, they check the name and tenant ID and click "Connect tenant" again to confirm. Confirmation should come soon, since the Microsoft sign-in expires after a short time. Claude uses the sign-in to check the role and read the label list, not to read files or email.